A CAD lead whose shop designs in SolidWorks wonders why the plant's setup record lists his tool as `file` while the ERP shows as live. The `### Systems` heading in the Claude for Manufacturing profile has one line per category, such as ERP, CAD, CMMS (the maintenance system) and Documents. Each line names whatever system the plant uses and gives one of four states: `live (supported)`, `live (custom)`, `file` or `none`.

```markdown
- **ERP:** Oracle NetSuite - live (supported)
- **CAD:** SolidWorks - file
```

Only Microsoft 365, Oracle NetSuite, Infor M3 and Autodesk Fusion can be `live (supported)`. SolidWorks is not on that list, so it stays `file` until the `custom-connector` skill has connected it, at which point its line becomes `live (custom)`.